**Design note: the Code tab in Claude Desktop third-party deployments after v1.37937.0**

Claude Desktop v1.37937.0 (2026-08-25) widened what the Code tab offered on third-party (3P) deployments and, in the same release, gave administrators more say over where sessions run and which folders are involved.

**Features carried over.** Several features that the standard app already had reached 3P users: the Files panel with Show in Files, emoji autocomplete and inline prompt suggestions in the composer, and interactive MCP app widgets inside the conversation. Claude could also be allowed to read output from the integrated terminal panel.

**Folder scope.** The Code tab's file pane and git panel were changed to follow `allowedWorkspaceFolders`, the administrator's folder setting.

**Session location.** The `disableDesktopLocalSessions` setting was added to Claude Code's `managed-settings.json`. It switches off Code sessions that run on the device, so only remote environments such as SSH are offered. Local remains visible in the environment menu, greyed out, with the explanation "Disabled by your organization".

**Remote reliability.** A remote-only policy depends on SSH holding up, and the release's Code fixes addressed that. A message sent during a reconnect was delivered when the host returned. Uploading Claude Code to the host survived a brief network pause. The false "Lost connection" card on idle sessions went away, and a reconnect stopped reporting lost output unless recovery had really been impossible.